**Worked example: a nightly batch job with staging and production workspaces**

A logistics team builds on the Claude API, so it has a Claude Console organization. It wants a nightly program that submits batches, with testing kept apart from live traffic.

**Step 1: divide by environment.** The organization already has its default workspace, as every Console organization does. The team adds two more, Staging and Production. A workspace added beyond the default can carry its own members, spend limits, and rate limits, so Staging gets a low spend limit and Production gets a shorter member list.

**Step 2: give the program an identity.** No person runs the job, so the team uses a service account, an identity that stands for a program instead of a person. Code acts as a service account in either of two ways: by using Workload Identity Federation or by using a service account key.

**Step 3: equip the engineers.** Engineers who try prompts by hand use Developer API keys, the keys that call Claude. Such a key can work in a single workspace or in several. The team keeps most keys to Staging and gives the on-call engineer one that covers both. Nobody uses these keys to manage the organization, which is the work of Console Admin API keys.

**Step 4: predict where output lands.** Each request to Claude runs in exactly one workspace, and the files and batches that it creates remain there. A trial batch submitted in Staging stays in Staging, and the nightly batches are found in Production.